**Working with test emails in Mailtrap's sandbox**

Email testing on the Mailtrap platform happens in its sandbox, and an AI assistant can work with the messages there through the Mailtrap plugin in the Claude marketplace, which is a Model Context Protocol (MCP) server. For sending a sandbox email, the tool is `send-sandbox-email`. Getting sandbox messages is covered by `get-sandbox-messages`, and showing a sandbox email message by `show-sandbox-email-message`.